# Design note: nullability when storing Claude compliance activities

**Context.** We copy activities from the Compliance API (`GET /v1/compliance/activities`) into relational tables. Paired event types are tempting to store in one table each, but the pairs do not always agree on which fields are required.

**Consent: an asymmetric pair.** `user_consent_recorded` means a user granted a consent for a specific entity, such as consumer health consent for an MCP server. It guarantees `consent_type`, `entity_id` and `entity_type`. One example of `consent_type` is `commercial_terms`, used when the organization's primary owner accepted the Commercial Terms. Its counterpart, `user_consent_revoked`, means a user withdrew a consent granted earlier. There the same three fields are optional and nullable, and a fourth, `consent_id`, is likewise optional and nullable.

*Decision:* in a shared consent table, all four columns allow null. The three-field requirement is enforced only for rows of type `user_consent_recorded`.

**Two-step verification: a symmetric pair.** `two_step_verification_method_added` and `two_step_verification_method_removed` report a method being added to or removed from a user's account. Each requires `method_id` (tagged, like "tsvm_..."), `method_type` and `user_id` (tagged, like "user_01HX...").

*Decision:* one table, with all three columns non-null.

**Tunnel token revocation.** `tunnel_token_revoked` reports that an access token for MCP tunnels was revoked. `token_id` is required. `token_name` is the label that an administrator chose when creating the token, and a token may have none.

*Decision:* look tokens up by `token_id`, and treat `token_name` as display text only.

| Activity type | Required type-specific fields | Nullable type-specific fields |
|---|---|---|
| `user_consent_recorded` | `consent_type`, `entity_id`, `entity_type` | none |
| `user_consent_revoked` | none | `consent_id`, `consent_type`, `entity_id`, `entity_type` |
| both two-step types | `method_id`, `method_type`, `user_id` | none |
| `tunnel_token_revoked` | `token_id` | `token_name` |